**Q: I'm planning a long soak test with the MCP Inspector. Does it hold every latency in memory, and can I trust the p99 afterwards?**

Memory stays bounded however long the load test runs. The first 10,000 latencies of each kind, successful and failed, are kept exactly, so a short run has exact percentiles. Later latencies fold into a histogram, whose percentiles are within 1% of the exact value. Your soak test's p99 carries that small tolerance.

The reported percentiles are `p50`, `p90`, `p95`, `p99` and `p999` (the 99.9th), computed by nearest rank. `min`, `max` and `mean` are always exact, whatever the length of the run.